**Content attributes of `anthropic.session.turn`**

The `anthropic.session.turn` span, emitted by the Claude API for Managed Agents sessions, has three attributes marked Content. Each is a JSON string that follows an OpenTelemetry schema:

- `gen_ai.system_instructions` (`SystemInstructions` schema): the system prompt in effect for the turn, present only on a thread's first turn.
- `gen_ai.input.messages` (`InputMessages` schema): user messages, tool results, `system.message` events and messages from other threads.
- `gen_ai.output.messages` (`OutputMessages` schema): the agent's messages, tool uses and tool results.

Advisor threads omit the first two.